**True or false: five claims about Anthropic's access to an EFS bucket**

Enterprise Frontier Safeguards (EFS) can use an Amazon S3 bucket that the customer holds. Anthropic reaches it through IAM roles defined in a CloudFormation template. Each claim below concerns the transcripts role or the review role. A *source identity* is the label that names a session's job.

**1. "The role that writes transcripts can fetch them again."**
False. The transcripts role is granted no `s3:GetObject` at all.

**2. "The review role can open a transcript, because it has `s3:GetObject`."**
False. Its `s3:GetObject` grant lists two resources, `review-cases/*` and `review-responses/*`. Transcripts live under `transcripts/`, which is not among them.

**3. "Anthropic's review role can edit a response that the customer saved."**
False. Under `review-responses/`, the role can get and list objects. It cannot write, change or delete them. A session labeled `anthropic-efs-review-removal` has less access still and can neither read nor list responses.

**4. "`anthropic-efs-review-cases` and `anthropic-efs-review-responses` differ in name but not in permissions."**
True. Either identity can write, read and list cases, read and list responses, and write summaries and notices. Neither can delete. The statements behind these grants name neither identity. They shut out the removal identity instead:

```yaml
StringNotEquals:
  aws:SourceIdentity: anthropic-efs-review-removal
```

**5. "Every write by these two roles is refused if the name is already in use."**
False, by one exception. Transcripts, probes under `transcripts/test-setup/*`, review summaries and review notices must be sent with `If-None-Match`, and S3 refuses such a write when the name is taken. The policy enforces this with a `Null` condition that sets `s3:if-none-match` to `"false"`. The statement for `review-cases/*` has no such condition.